**In the TypeScript Claude Agent SDK, how does a bad `skills` entry surface? Thrown error or something in the message stream?**

It's thrown. Starting with TypeScript Agent SDK 0.3.221, an entry that can't serve as an exact skill name produces an `Error` whose message states the rule that was broken, and `query()` rejects the list before the Claude Code process has been started. Setting `skills: ["docs:*"]`, for instance, throws:

```text
Invalid skill name "docs:*": wildcard-suffix names are not allowed; list each skill by its exact name.
```

Resolve that one by naming each skill exactly, or by using `skills: "all"` to let Claude invoke every discovered skill. TypeScript versions older than 0.3.221 skipped this check.